**Every request seems to come from nobody**

Fatima is adding an ownership check to a design studio's MCP (Model Context Protocol) server, so that only the person who started a project draft can change it. Staff sign in with their own accounts, yet the value she logs for the sender shows `None` no matter who is signed in.

She is looking in the right place. An MCP server finds out which person sent a request from the `subject` field of the OAuth access token that comes with the request. The field isn't filled in on its own: until the developer sets it, `subject` is `None` for everyone.

Fatima sets the field first. Her server can then save who may use each handle, the ID it gives Claude for a draft, compare `subject` with that list, and refuse requests from anyone who isn't on it.